**New Managed Agents session refused while older sessions are unaffected**

A 400 error on a new session, with existing sessions untouched, can come from a custom tool name in Claude Managed Agents (beta). Inspect the session's own agent with overrides applied. Then inspect each agent listed in `predefined_agents` under `subagents` and under `workflows`; that list is `predefinedAgents` in Java and PHP and `PredefinedAgents` in C# and Go. If any of those agents carries a custom tool named with the `ant__` prefix, the new session is refused.